Organization-wide webhooks in Claude Security were not copied when most Claude Enterprise projects moved from the earlier version to the latest version. To have them in the latest version, an organization owner must create them again, and the place to do so is the Webhooks page. Anthropic gave this instruction in the Claude changelog entry dated November 23, 2026, which retired the earlier version.